A nonprofit's part-time treasurer is bringing a handful of quiet donation wallets into TRES Finance. None of them sees many transactions, and she worries that she will be forced through a final stage meant for busy accounts, or rushed along without knowing what has been done.

The `tres-onboarding` skill in the TRES Finance plugin for Claude Code handles both concerns. It tells Claude to work through the 8 steps in order and, after each one, to summarize briefly what was accomplished and ask whether the user is ready to move on. She controls the pace at every transition.

A step that isn't relevant can be skipped. The skill's own example is hers: rollup rules, the last step, set up transaction aggregation for high-volume wallets, so a user with no high-volume wallets that need them can skip it.